**Q: I have a `PreToolUse` hook matching `Skill` in Claude Code. It should catch every skill use, but it stays silent when I type the skill's name myself. Bug?**

That is expected behavior. A `PreToolUse` hook matching the `Skill` tool fires only when Claude calls that tool. Typing `/skillname` directly bypasses `PreToolUse`, so your hook never sees it.

The event that covers the direct path is `UserPromptExpansion`, which runs when a user-typed command expands into a prompt before reaching Claude. It matches on the command's name and can block the expansion or add context. To see both routes into a skill, keep the `PreToolUse` hook for Claude's own calls and add a `UserPromptExpansion` hook for the typed ones.